# Design note: what an empty field means in Compliance API activities

We are storing activities from the Claude Compliance API feed (`GET /v1/compliance/activities`) in tables. Many fields are optional or nullable, and in several cases the absence carries information. These columns must therefore allow empty values, and readers should interpret them as follows.

**Compliance markers.** A taint is a compliance marker on an organization, such as the one that records its HIPAA configuration. `org_taint_added` names the new marker in `taint`. Its `workspace_id` is the tagged ID of the workspace that the marker was applied to, and the field is unset when the marker was applied at organization scope. `org_taint_removed` names the marker that was taken off in its own `taint` field.

**Removed members.** `org_user_deleted` records a user's removal from the organization. `deleted_user_email` is filled in only when the address is known. `deleted_user_id` holds the member's tagged ID, e.g. "user_01HX...", and is also optional and nullable.

**Security control attestations.** `org_security_control_attestation_updated` tracks an administrator's attestation for a security control. Three of its fields have defined gaps:

- `previous_status`, the status before the change, is absent when `action` is "attested".
- `status`, the attested status, is absent when the attestation was cleared.
- `review_date` is absent in two cases, when the attestation had no end date and when it was cleared. When present, it is an ISO 8601 date for the UTC day on which the attestation was due to stop taking effect.

An empty `review_date` alone cannot separate its two cases, so queries read it together with `action`.